No training on your data by default is Anthropic's commitment for Team and Enterprise plans, and it is offered to revenue leaders together with enterprise security and full audit trails. These three controls are what Anthropic lists for sales organizations adopting Claude. They appear twice on the Claude for sales solutions page, once among the reasons sales leaders choose Claude and again in the FAQ.